Lyft's outlook for Claude, as given in Anthropic's case study, is that the model will handle increasingly complex support issues and so give customers time back. Human agents will stay focused on issues requiring human empathy and understanding. Lyft's goal is a support experience that feels personal whether the customer is interacting with AI or with a human.